An operating advisor covers a project-based engineering contractor, a field services firm and a software company. He wants ideas beyond the finance department for each.

The `ai-readiness` skill in the private-equity plugin of Anthropic's anthropics/financial-services repository has Claude look for patterns in two further areas. On the revenue and front-office side, these are first drafts of RFPs (requests for proposal) and proposals, a big lever if revenue is project-based; sales call summaries and CRM hygiene; customer support ticket triage and first-response drafting; and quoting for configured or complex products. Operations patterns depend on the sector: SOP (standard operating procedure) and quality documentation generation, scheduling and dispatch for field services and logistics, and code generation and review for software portfolio companies. His contractor matches proposal drafts, his field services firm matches dispatch, and his software company matches code work.